Terminal Year Metrics is a short list at the bottom of the DCF (discounted cash flow) Inputs tab in the initiating-coverage skill's financial model. It gives four figures for the final projection year, which is 2029E in the template: revenue, EBITDA (earnings before interest, taxes, depreciation and amortization), EBIT (earnings before interest and taxes) and unlevered FCF (free cash flow). The tab is built in Step 7 of Task 2, and the skill is in the equity-research plugin of Anthropic's anthropics/financial-services GitHub repository.